# Choosing a Claude Code code intelligence plugin for compiled languages and Python

Each code intelligence plugin links Claude Code to a language server for a single language over the Language Server Protocol (LSP), telling Claude Code which command starts the server and which file extensions it covers. Choosing one is a matter of matching your language, then installing two things: the plugin and the server binary that it launches. The two names usually differ, so read both. These plugins work in terminal sessions and not in cloud sessions.

| If Claude edits | Install this plugin | And this binary | Which comes from |
| :- | :- | :- | :- |
| C or C++ | `clangd-lsp` | `clangd` | the command in the plugin's README |
| C# | `csharp-lsp` | `csharp-ls` | a .NET tool |
| Go | `gopls-lsp` | `gopls` | `go install` |
| Java | `jdtls-lsp` | `jdtls` | Eclipse JDT.LS |
| Kotlin | `kotlin-lsp` | `kotlin-lsp` | JetBrains' Homebrew tap |
| Python | `pyright-lsp` | `pyright-langserver` | the `pyright` package |
| Rust | `rust-analyzer-lsp` | `rust-analyzer` | a rustup component |
| Swift | `swift-lsp` | `sourcekit-lsp` | the Swift toolchain, which includes it |

A few rows are easy to misremember. Python's binary is `pyright-langserver`, although its package is called `pyright`. The C# binary ends in `-ls` while the plugin ends in `-lsp`. Swift's plugin is named for the language, but its binary is `sourcekit-lsp`. Kotlin's plugin and binary share one name.

C and C++ share `clangd-lsp`. Java and Kotlin have separate plugins, so a project with both languages needs `jdtls-lsp` and `kotlin-lsp`, each with its binary.